An IT lead at a logistics company has been emailing team managers every month to ask which connected tools, such as Atlassian or GitHub, their people actually use inside Claude. The answers arrive late and never agree.

Her organization is on a Claude Enterprise plan, so the Get Connector Usage endpoint of the Claude API can replace the survey. It returns the organization's usage metrics per connector for a given day, sorted by connector name:

```
GET /v1/organizations/analytics/connectors?date=2026-03-10
```

Two conditions apply. The endpoint is available to organizations on a Claude Enterprise plan, and the request needs an API key with the `read:analytics` scope. Results use cursor-based pagination: when a response includes a `next_page` value, she sends it back in the `page` parameter to fetch the following rows.